Months into production, a busy grading assistant for an online coding bootcamp has cached its tool definitions, loads tools on demand and trims stale results. Traces on the Claude API still show one habit: for every student it fetches the submission, the test output and the rubric score, one small call at a time.

That pattern is the cue for programmatic tool calling, the fourth step in the suggested rollout for a high-volume Claude agent, after prompt caching, tool search and context editing. It is worth considering when repetitive chains of small tool calls could run as a single batch. Claude writes one script, Anthropic's code execution sandbox executes it, and the intermediate results stay out of the conversation history. The fit depends on the chain being runnable as one script, which the per-student lookups are.